Claude enhanced three kinds of work at PayPal, according to the PayPal case study on claude.com: merchant underwriting, compliance review, and deal cycles. It increased review efficiency and consolidated data that had previously been spread across multiple siloed tools. The study reported that reviews which once took hours took a fraction of the time.